A platform engineer sees an unexpected process start whenever his Agent SDK service opens a particular repository. He needs to know which file in that repository can cause it, and which option value lets it load.

The answer lies in the `settingSources` option (`setting_sources` in Python). With `"project"` included, the session loads the working directory's `.claude/settings.json`, runs that file's `SessionStart` hooks, and can start the MCP servers listed in `.mcp.json`. With `"local"` included, the session loads `.claude/settings.local.json` and runs its `SessionStart` hooks. A `SessionStart` hook is a command that runs when the session begins.

He therefore has three files to inspect: the two settings files for hooks, and `.mcp.json` for servers. Omitting `settingSources` also lets a session run commands from the working directory at startup, so leaving the option out doesn't avoid the issue.